The top-level `type` of an Inference hooks frame names its event type, and Anthropic may add new ones. Skipping isn't possible here, since the request is still waiting for a verdict. When your AI security server meets an unrecognized value, respond with HTTP 200 and an allow:

```json
{
  "action": "allow"
}
```

An error status would count as a webhook failure, and sustained failures trip the circuit breaker that stops enforcement. Inference hooks are available only to Claude Enterprise organizations.